Priority Tier usage on the Claude API can be tracked through six headers exclusive to that tier. How many Priority Tier tokens are left before rate limiting is shown, to the nearest thousand, by `anthropic-priority-input-tokens-remaining` and `anthropic-priority-output-tokens-remaining`. The maximums per rate limit period are in `anthropic-priority-input-tokens-limit` and `anthropic-priority-output-tokens-limit`, while the times the limits are fully replenished are in `anthropic-priority-input-tokens-reset` and `anthropic-priority-output-tokens-reset`.